Halfway through tagging a museum's digitized archive, an agent's bulk job goes quiet. The developer's watchdog guesses from the silence that it crashed and marks it failed, though the work later continues.

Claude Managed Agents (beta) has an event for this state. For a dynamic workflow run, the many-piece job an agent starts within a multiagent session, `workflow_run.status_idle` means the run was paused; the state's name is `idle`. It carries `workflow_run_id`. Reaching the session budget, the session's spend cap, is one example of a cause, and runs the budget paused resume once it is raised or removed.

Two limits shape the interface. The event doesn't say why the run paused, so the label should read "Paused" rather than "Out of budget". A pause after an interrupt might not send the event at all. The end of a run is signalled by `workflow_run.status_ended`.